**Q: Must I configure a trigger and a keep value before tool result clearing will work alongside Claude's memory tool? I want the smallest possible request.**

Neither is required, since the edit can be its type alone. What matters is that the memory tool and the clearing edit appear in the same request, with the `context-management-2025-06-27` beta. In Python:

```python
client = anthropic.Anthropic()

response = client.beta.messages.create(
    model="claude-opus-5-6",
    max_tokens=4096,
    messages=[{"role": "user", "content": "Hello"}],
    tools=[{"type": "memory_20250818", "name": "memory"}],
    betas=["context-management-2025-06-27"],
    context_management={"edits": [{"type": "clear_tool_uses_20250919"}]},
)
```

The defaults are a trigger of 100,000 input tokens and 3 recent tool uses kept. On Claude Opus 5.6, used here, and on Claude Sonnet 5.6, the API doesn't warn Claude before clearing, so check that it saves what it needs.